A plugin author already has a tool that draws a line just above the Claude Code prompt. She wants to add a context forecast as well and assumes that each will get its own space.

The forecast she has in mind is Token Weather, a mod in the anthropics/claude-code-playground repository, and its README warns against that assumption. There is one band per session, and another plugin that draws `AbovePrompt` competes for the same band. `AbovePrompt` is the UI component for the strip above the prompt. Token Weather draws its single line there through the `ui.render` hook with `{component: "AbovePrompt"}`.

She should check whether her own plugin draws that component. She can try the mod for a single session from the repository's `claude-code/mods` folder, on Claude Code 2.1.287 or later:

```bash
claude --plugin-dir ./token-weather
```